Fifty PDFs uploaded to Claude Platform and never mentioned in a message produce no upload charge, and listing or deleting them afterward is free too. If three of them are later attached to Messages API requests by `file_id`, their content counts toward the input tokens of those requests. That split between free file operations and billed message use is how the Files API charges.